This `footerLinksRegexes` entry, placed in Claude Code's user or managed settings, matches issue keys such as `PROJ-1234` and builds each link from the captured key:

```json
{
  "footerLinksRegexes": [
    {
      "type": "regex",
      "pattern": "\\b(?<key>PROJ-\\d+)\\b",
      "url": "https://issues.example.com/browse/{key}",
      "label": "{key}"
    }
  ]
}
```

When `PROJ-1234` appears in a tool result or in Claude's reply, the footer below the input box gains a clickable `PROJ-1234` badge that links to `https://issues.example.com/browse/PROJ-1234`.